**Preserved thinking blocks and the three inputs they depend on**

Preserved thinking blocks are `thinking` blocks from earlier Claude responses that a request sends back. The Claude API's history-editing check looks at whether three things changed since each block was produced: the system prompt, the tool list and the earlier messages. A difference in any one can end in a 400. The check covers Claude Fable 5.2 and 5.1, Claude Mythos 5.2 and 5.1, Claude Opus 5.6 and 5.5, and Claude Sonnet 5.6 and 5.5, with enforcement that varies by model and platform. The durable fix belongs in the harness (the code that builds each request), which has to stop editing history.